**`retries_exhausted` in sessions with workflow runs**

A `session.status_idle` with `retries_exhausted` means the Claude Managed Agents (beta) agent gave up on an error. It can come before or after the agent read a dynamic workflow run's ending notice (the server's message that the run ended), and the event does not say which, so it does not count as done. If the session goes `running` again on its own, the agent is taking its turn on a notice: wait for the next idle. Otherwise treat it as a failed agent turn, and either send a `user.message` to let the agent go on or read each run's result from its `workflow_run.status_ended`.